# Decision guide: what can you conclude from a Compliance API activity?

Some activity types returned by the Claude Compliance API's `GET /v1/compliance/activities` support narrower conclusions than their names suggest.

**You see `group_member_removal_failed`. Is everyone still in the group?** Not necessarily. The removal request failed, but part of the requested list may have been removed first.

**You see no per-request Inference hooks events. Was all traffic inspected and allowed?** You cannot assume so. Inference hooks send calls to the organization's endpoint for an allow or deny verdict. If those calls pass a failure threshold, `inference_hooks_circuit_breaker_tripped` is recorded and inspection is suspended automatically to protect live traffic. Per-request activities are not recorded while it is tripped, and requests pass uninspected (fail open) or are rejected (fail closed) according to the failure handling setting.

**You see `mcp_server_managed_auth_issuer_registered`. Is the issuer trusted?** The type alone does not say. It means an administrator asked an MCP server's authorization server to trust an identity issuer for enterprise managed authorization, also called auto-connect, and it appears for acceptance, refusal and unclear answers alike. Its absence proves little either. Most attempts that stopped before Claude tried sending the request, for instance when the administrator declined at the authorization server's sign-in page, leave no record, and a later-stage attempt is rarely unrecorded as well.

**Can you count `mcp_server_managed_auth_token_exchanged` events to total failed auto-connect attempts?** No. The type reports outcomes of users' attempted token exchanges, but same-cause failures may be collapsed into one report until the cause changes. Refusals that come before an exchange is attempted go unreported, apart from the `error_type` failures `connector_scope_not_granted` and `identity_assertion_refused`.